To see the full text of something already pasted into agent view's task input in Claude Code, paste it a second time. From v2.1.207, a repeat paste of identical text opened up the existing `[Pasted text #N]` placeholder, where earlier versions inserted a duplicate. That version also fixed row labels in this research-preview screen: when accepting a plan gave a background session its name, the session's row began displaying it.